"Where did the photo go?" asks a reviewer at a crop-disease diagnosis app. Anthropic flagged a message for investigation, and the stored copy shows a placeholder where a farmer's leaf picture should be. The developer suspects a broken upload path.

Nothing is broken. In Enterprise Frontier Safeguards (beta), Anthropic sends a Safety Case, a request to investigate a set of messages, and writes a Transcript of each message it kept a copy of. A Transcript is a readable JSON copy of the prompt and Claude's response, and it isn't exact. An image or a document can appear as a placeholder, thinking blocks are removed, and MCP server tokens are redacted.

To open the right file, read `transcripts[].object_key` in the Safety Case file. That value gives the Transcript's location in your bucket, and it's `null` if Anthropic kept no copy.